# Worked example: a new CA for a Docker Compose MCP tunnel

Priya runs a Claude Enterprise MCP tunnel with Docker Compose. She supplied no certificate, so the setup component created the tunnel's certificate authority (CA), which now needs replacing. She works on the first host, in the install's deployment directory.

Her first check compares the `setup` service and `.env` with the reference deployment. The allowed differences are her own values, forward proxy lines and a `COMPOSE_PROJECT_NAME` line, and she finds nothing else. An Owner confirms that the tunnel has room for another CA, which has to be true before she deletes anything.

Rerunning setup alone would not produce a new CA, because setup keeps one that it finds in `data/`. Priya therefore records the old fingerprint, asks the Owner for a token from **Setup tokens**, and removes the stored CA with the token ready to paste:

```bash
sudo rm data/ca.crt data/ca.key
```

There is no undo, and nothing can renew the server certificate until setup passes, so she runs setup at once:

```bash
(
  printf 'Setup token: '; read -rs API_TOKEN; echo
  export API_TOKEN
  docker compose run --rm -T -e API_TOKEN setup </dev/null
)
```

The token reaches the container as `API_TOKEN`. Setup writes its CA and the proxy's server certificate to `data/`, and the last log line reads `init completed successfully`.

She then tests whether the stored CA signed the stored server certificate:

```bash
sudo openssl verify -no-CApath -no-CAstore -CAfile data/ca.crt data/tls.crt
```

The check prints `OK`, so she continues by rerunning `docker compose logs --since 1h mcp-proxy` until `TLS certificate reloaded` appears with a time after setup ran. Had the check not printed `OK`, she would have stopped and revoked nothing.